**`review-responses/` is read-only for the EFS review role**

Two review prefixes get different treatment in the Amazon S3 Terraform file for a customer-held bucket in Claude Platform's Enterprise Frontier Safeguards (EFS). Under `review-responses/*`, the role for review files can get and list objects but is granted neither writes nor deletes. Under `review-cases/*`, it can additionally put objects, as long as the request specifies `aws:kms` and the bucket key's ARN; `If-None-Match` is not demanded there. The statements are `ReviewReadsCasesAndResponses`, `ReviewListsCasesAndResponses` and `ReviewWritesCasesNamingTheKey`, all in the policy `anthropic-efs-review-<bucket_name>`.